**Q: I usually just type "write tests" into Claude Code. Is there a better way to phrase that?**

Yes: name both the file and the scenario you care about. Anthropic's communications kit for Claude Code rollouts gives this template for writing tests:

```
write tests for [file] that cover the edge cases around [scenario]
```

The `[file]` placeholder tells Claude Code which code is under test, and `[scenario]` tells it which situation's edge cases to go after. A filled-in version might be "write tests for the date parser file that cover the edge cases around leap years," with your real file path in place of the description. Since Claude can be confidently wrong, look over the diff before committing the new tests.